**Questions and answers: bringing Stripe into Claude Tag channels**

*Our team wants Claude to field billing questions in our channels. Which feature does that?*

The Stripe connector for Claude Tag. After Stripe is connected, Claude can answer questions about billing and subscriptions wherever the connector is on for a channel.

*Is this connector an MCP server?*

No. It is a connector that calls Stripe's HTTP API.

*Is it the same thing as a personal connector that a member has in claude.ai?*

It is not. A member's personal claude.ai connector is a separate thing from the Claude Tag Stripe connector.

*Where is it added, then?*

In the organization's settings. An admin opens **Organization settings > Claude Tag > Claude's connectors**, clicks **Add**, and picks **Stripe**. After completing the connect form, the admin clicks **Connect**, which saves the connector. The first credential added for a service from that tab is on in every workspace and channel as soon as it is saved, so an admin who wants narrower reach should check where a new connector applies before clicking.

*We have a long thread already running about a billing issue. Do we have to start over?*

No. In a thread that already exists, ask Claude to use Stripe by name, for instance `@Claude use Stripe to look at this subscription.` New threads need no such request, because they pick up the connector on their own.